The shortening logic in a choir-rehearsal planning assistant works well, and its small team has no wish to rewrite it. It summarizes early turns, resends recent ones verbatim, and on Claude Fable 5.2 the resent turns fail the preserved-thinking check, because their `thinking` blocks were produced with the full history in place.

The team can keep the scheme in either of two ways. One is to strip thinking from the retained turns as a deterministic, recorded strip. The other is to send `drop_block`, which has the Claude API drop the blocks that no longer match. Both lose the same reasoning; the strip is explicit, while `drop_block` takes one field. The same choice covers background compaction.

Putting `drop_block` in production code opts every request that carries it into enforcement, so fixes for other history edits should land first. The team should measure the cost and record its decision.